**I'm new to sales tooling and a colleague told me to try the RocketReach plugin with Claude. What is it supposed to let me do?**

According to its Claude marketplace listing, the RocketReach plugin does three broad things. First, it helps you find the right people and companies using rich search and buyer signals. Second, it gives you access to verified emails, phone numbers and social profiles. Third, it lets you enrich accounts. The company lookup, for example, returns details such as domain, employee size, location, revenue and industry. All of this is delivered through a one-click RocketReach MCP server integration for Claude Code and Cowork.